`scheduled_task_trigger` on a Compliance API remote session says what started the scheduled task's run that created the session. Its values are `scheduled` (the task's schedule), `github_event` (a GitHub event), `api` (a call to the task's endpoint) and `on_demand` (a request to run it now), and more may be added. It is set only on sessions returned as the user's chat. It is null when not known, and always null on the list endpoint, `GET /v1/compliance/apps/sessions/remote`.